**From plugin files to `POST /v1/agents` fields**

Referring to a plugin's prompt and skills by file path requires a translation into what `POST /v1/agents` receives. These are the resolved forms:

```
system: "<inlined contents + append>"
system: "<text>"
skills: [{type: custom, skill_id: <uploaded-id>}]
```

The first comes from `system: {file: ../../<plugin>/agents/<agent>.md, append: "..."}`, the second from `system: {text: "..."}`, and the third from `skills: [{path: ../../...}]`. Writing `skills: [{from_plugin: ../../<plugin>}]` uploads each `skills/*` in that directory. The deploy script in Anthropic's anthropics/claude-for-legal repository performs these conversions on its `agent.yaml` manifests, which otherwise use the API's real field names.